**Q: If I map a directory group to "Custom" in Claude, do those people get regular User access plus some extras?**

They don't start from User access. Members assigned the Custom role have no default permissions at all. Their access is determined entirely by the custom roles assigned to their groups in Claude, so those custom roles define what the members can do.

You can map an Identity Provider (IdP) group to Custom under **Enable group mappings**, which works with Just-in-time (JIT) provisioning or SCIM directory sync. Custom is a role on Claude Enterprise plans, both seat-based and usage-based. The Team plan's roles are only Owner, Admin and User, and Claude Console's role list doesn't include Custom.